The NPI Registry integration, which gives Claude access to the CMS NPPES registry of US healthcare providers, is installed in Claude Code as a plugin. Run these two commands in order:

```
/plugin marketplace add anthropics/healthcare
/plugin install npi-registry@healthcare
```

After that, restart Claude Code. The last step is to verify that the server is connected:

```
/mcp
```